Twelve-week training plans from a running-coach app sometimes stop in week nine with an unclosed bracket. The developer, evaluating Claude from OpenAI client code, has written a helper that patches in the missing braces.

The helper should go. In the Claude API's OpenAI SDK compatibility layer, a request with `response_format` (the field that supplies a JSON schema for the reply) can end with `finish_reason: "length"`, and the JSON may then be cut short or absent. The app discards that output and sends the request again with a higher `max_tokens` or `max_completion_tokens`.

If the second attempt ends the same way, the app stops resending. The next step is checking that the prompt and the schema ask for the same keys and values. On models later than Claude 5.5, `"length"` can also mean that the response doesn't match the schema.